**Errors a platform can leave alone under direct application**

Some platforms offering Enterprise Frontier Safeguards (EFS) through the Claude API have customers who send their applications straight to Anthropic. Such a platform has no eligibility list to fetch and no customers to mark. If it tries anyway, asking for the newest list version returns 404 and marking a customer returns 403, and both responses are normal. A platform whose customers don't apply directly should treat a 403 on marking differently and ask its Anthropic account team.